Agent token claims differ after self-hosted Claude Managed Agents is upgraded from 0.17.0 or earlier, which affects any service that verifies those tokens. Such a service needs its rules updated for the new claims. If the rules are left as they were, a deny rule written against the `sub` claim lets tokens through. Include each verifying service in the changes you make for the upgrade to 0.20.0.